Alma's listing in the Claude marketplace names three things a user can do after connecting the AI nutrition coach to Claude. The user can ask Claude questions about their actual diet, receive personalized guidance, and close nutritional gaps faster. These are the listing's own claims about the benefits of bringing Alma's nutrition data into Claude.